A part-time bookkeeper serving a small tech startup spends most of his hours on individual entries: adding them, looking them up, correcting them and removing duplicates. He wants to know whether an accounting add-on for Claude handles entries directly or only summarizes them.

The tool list of QuickStart, the accounting plugin in the Claude marketplace, is where he finds out. Its record tools include these ten:

```
create_record
read_record
update_record
delete_record
list_records
read_record_sublist
get_record_model
get_record_apply_candidates
execute_record_action
execute_record_transform
```

The first five names line up with his routine of adding, reading, changing, removing and listing entries. The other five refer to sublists, record models, apply candidates, actions and transforms. QuickStart's listing, at claude.com/marketplace/plugins/quickstart, says the plugin lets users take action as well as get answers from financial data.